**I just came across Anthropic's "Building multi-agent systems: When and how to use them." Is it a standalone piece, or did I miss earlier installments?**

You didn't miss an earlier installment. Published on January 23, 2026, it was the first in a series of Anthropic posts on multi-agent systems. It concentrates on the orchestrator-subagent pattern, in which a lead agent spawns and manages specialized subagents. For neighboring topics it points to other Anthropic writing: "Building effective agents" for single-agent patterns, "Effective context engineering for AI agents" for context management strategies, and "How we built our multi-agent research system" for a deep dive into how Anthropic built that system. Cara Phillips wrote it, with contributions from Paul Chen, Andy Schumeister, Brad Abrams and Theo Chu.